The "everything else" term collects time spent outside the model during a Claude API task. It appears in the approximate formula task time = calls × time to first token + output tokens ÷ output speed + everything else. Six things fall under it: tool execution, the network, queues, a compaction, a rate-limit retry, and the application's own processing. Reducing this term is one of the five ways to shorten a task.